`whiteboard:write:import` is the granular OAuth scope that the Zoom plugin's scopes reference (granular-scopes.md, in Anthropic's knowledge-work-plugins repository) assigns to the Zoom endpoint "Create a new whiteboard by import"; `whiteboard:write:import:admin` is listed alongside it. The companion endpoint in the Whiteboard Import group, "Get whiteboard import status", is a read and lists `whiteboard:read:import:admin` and `whiteboard:read:import`.